**Deleting the CloudFormation stack of an EFS bucket**

Deleting a bucket's CloudFormation stack removes Anthropic's access to that Amazon S3 bucket while leaving the bucket and its key intact. This is the CloudFormation way to finish retiring customer-owned storage in Enterprise Frontier Safeguards (EFS, beta), and it comes only after the storage destination's delete finishes or your Anthropic account team approves. Look in your deploy command for the stack's name: `anthropic-storage-<RoleDigest>`, or `anthropic-storage-<organization ID>` when the setup uses fixed role names.